# Troubleshooting: Misreadings of "Final" in MCP's SEP-2596

SEP-2596, "Specification Feature Lifecycle and Deprecation Policy", sets out how features of the Model Context Protocol (MCP) are retired. The word "Final" causes several mix-ups.

**Symptom: you treat the SEP as the latest requirements because it is marked Final.**
The status applies to the proposal. SEP-2596 is a Process SEP, created 2026-04-17, with Den Delimarsky (@localden) as both author and sponsor. Having reached Final, it is preserved as a historical record and does not reflect later protocol changes. Check the current specification and its changelog for authoritative requirements.

**Symptom: "Final revision" and "Final SEP" seem to contradict each other.**
They are two senses of one word. A specification revision becomes Final when a later revision supersedes it. A SEP reaches Final when its status advances under the SEP guidelines. Where context does not make the sense clear, SEP-2596 writes "Final revision" or "the SEP reaches Final".

**Symptom: you find a Removed feature in a Final revision and assume it is still usable.**
That documentation is expected. A Removed feature has been deleted from `draft` and will be absent from the next Current revision, yet it remains described in the Final revision it last appeared in. An implementation aimed at that next Current revision MUST NOT depend on it.

**Symptom: you look in SEP-2596 for the rules on Draft, Current and Final revisions.**
The MCP versioning guide defines that revision lifecycle. SEP-2596 covers features of the core specification: protocol messages, capabilities, transports, schema types, and normative behavioral requirements. SDK-specific APIs and registry policies are outside it too.